**Q: I searched my report for an incident ID, and it's written right there in the text several times. Why did my vector search bring back other sections instead?**

Specific identifiers are a weak spot of semantic search in a RAG (retrieval-augmented generation) pipeline. The Claude Academy course "Claude with Amazon Bedrock" shows it with the ID "INC-2023-Q4-011". Although that exact string occurs multiple times in the relevant sections, semantic search may still return sections that only look similar in meaning and lack the information you need. The cause is that semantic search compares meaning and does not check for exact text matches. For a query like yours, add a lexical search such as BM25, which looks for the literal term.